402, 403, 404 and 413 are non-retryable Claude API statuses, each with its own common cause. 402 `billing_error` stems from a billing or payment problem. 403 `permission_error` means the operation is not allowed for the credential in use. 404 `not_found_error` covers an unknown endpoint as well as a model that is not found or not available to your organization. 413 `request_too_large` appears when the request exceeds size limits.